**Keeping everything on the cloud bill you already have**

A retail chain's procurement lead, Samuel, dreads onboarding another vendor. All of the company's infrastructure already runs on AWS and is paid through that account, and he would like the developers' Claude Code usage to show up there too.

Claude Code can connect to Claude through a cloud provider, which lets an organization inherit that cloud's existing compliance controls and billing. The match depends on the cloud in use. Amazon Bedrock is the choice for AWS, Google Cloud's Agent Platform for GCP, and Microsoft Foundry for Azure. Samuel's company would pick Amazon Bedrock.

One point belongs in his plan: cloud sessions, cloud scheduled tasks, Code Review, Remote Control, and the Chrome extension require a Claude subscription. If developers want those features, he should plan whether they also need Claude for Teams or Enterprise seats.